`earnings-preview`, a command in the equity-research plugin of Anthropic's `anthropics/financial-services` repository, directs Claude to load a skill of the same name and produce a pre-earnings analysis. The analysis has three parts: consensus estimates, key metrics to watch, and bull/base/bear scenarios. The instruction in the command file reads:

```markdown
Load the `earnings-preview` skill and build a pre-earnings analysis with consensus estimates, key metrics to watch, and bull/base/bear scenarios.
```

The repository's README states that its agents draft analyst work product for review by a qualified professional and do not make investment recommendations.